**Q: Hi! A customer of ours set up their own bucket and key for Enterprise Frontier Safeguards. If we shift them to our regular non-EFS workspace, does that setup follow along, and do we need their say-so?**

It doesn't follow along, and yes, you ask them first. A Claude Platform workspace without Enterprise Frontier Safeguards (EFS) never uses a customer's own bucket or key. Requests routed through it fall under that workspace's own settings for storage, retention and Anthropic Human Review. The customer-held bucket and any key stay attached to the customer's linked workspace, the one linked to their user profile.

When a customer holds their own bucket, asking them is a defined step that comes before you move their traffic. Once you do move it, keep sending their user profile ID with the requests.